Once the clinical-trial-protocol skill (anthropics/healthcare) has joined its protocol sections into one document, the workflow records that the concatenation step, Step 5, is finished. The completion mark and the path of the final file go into `waypoints/02_protocol_metadata.json`. Completion is also recorded in a second JSON file, where the step appears at the end of the list of completed steps. That second file is `waypoints/intervention_metadata.json`:

```json
"completed_steps": [
  "00-initialize-intervention",
  "01-research-protocols",
  "02-protocol-foundation",
  "03-protocol-intervention",
  "04-protocol-operations",
  "05-concatenate-protocol"
],
```